Every week, Beatriz enters new Model Context Protocol (MCP) client apps by hand into the authorization server she operates for a university. She once tried letting clients sign themselves up and formed strong opinions about both approaches. She would like to hear how other operators decide which client is which.

Client identity and registration is in scope for the MCP Authorization Interest Group. The topic gathers operator experience with four approaches: Dynamic Client Registration (RFC 7591), Client ID Metadata Documents, software statements, and pre-registered clients. Beatriz has experience with the first and the last. She can share it by starting or joining a thread in `#auth-ig` on the MCP Contributors Discord. No membership approval is needed, and attending the call is optional because async participation in threads is equally valued.